**Controlling extended thinking from Python agent code**

Developers who wanted fine-grained control over Claude's extended thinking in the Python Claude Agent SDK got a dedicated setting in release 0.1.36. Three configuration types came with it, named `ThinkingConfigAdaptive`, `ThinkingConfigEnabled` and `ThinkingConfigDisabled`, and together they form the `ThinkingConfig` types. The new setting outranked the earlier token limit, `max_thinking_tokens`, which became deprecated in the same release. The setting itself is the `thinking` field on `ClaudeAgentOptions`.